Turning on the browser extension for a Team or Enterprise organization does not settle whether Claude can use it inside Claude Cowork, since a distinct capability setting controls that. Users' browsers also still need the extension installed or deployed. The split exists because Cowork is administered apart from Claude in Chrome, whose organization setting covers letting users use the extension.